**Less schema overhead for structured outputs and tools in Ruby**

A deep copy of the JSON schema used to be made by the Ruby SDK's tracing on each structured-output call, and that per-call copy ended on 2026-12-07. Turning model classes and tools into JSON schemas also got quicker on the same date. Both changes were released as performance improvements in version 2.18.0 of the Anthropic Ruby SDK (anthropic-sdk-ruby).